**Search and context limits in agents built with the Claude Agent SDK**

On September 29, 2025, Anthropic named four example agent types that developers can build with the Claude Agent SDK. A finance agent helps evaluate investments by accessing external APIs, storing data and running code for calculations. A personal assistant agent books travel, manages calendars, schedules appointments and prepares briefs. A customer support agent handles high-ambiguity requests like service tickets and escalates to humans when needed. A deep research agent works across large document collections, searching file systems, synthesizing and cross-referencing sources, and generating detailed reports.

The deep research case raises the question of how an agent should search. One option is semantic search, in which the relevant context is divided into chunks, the chunks are embedded as vectors, and concepts are found by querying those vectors. The other is agentic search, in which Claude uses bash scripts like `grep` and `tail` on files. Anthropic says semantic search is usually the faster of the two, yet less accurate, harder to maintain and less transparent. Given those limitations, its suggestion is to begin with agentic search and add semantic search only if faster results or more variations are needed.

A second question arises when any agent runs for a long period, since Anthropic says context maintenance then becomes critical. The SDK's answer is its compact feature, which is built on Claude Code's compact slash command. When the context limit approaches, the feature automatically summarizes previous messages so that the agent does not run out of context.